A community theater's rehearsal tool logs what comes back each time a script is uploaded for Claude. The developer notices that the expiry time appears in some responses and is absent from others, depending on whether the script was meant to be temporary. The uploads still send a header added long ago.

That header is `files-api-2025-04-14`, the older beta header of the Claude Files API, and it alters the response. Requests that send it receive `expires_at` only when the file has an expiry. The Files API is out of beta, so the fix is to call `client.files` with no beta header, using Python SDK 0.124.0 or later. In that form, `expires_at` is `None` for a file without an expiry:

```python
import anthropic
from pathlib import Path

client = anthropic.Anthropic()
script = client.files.upload(file=Path("act-one.pdf"))
if script.expires_at is None:
    print("No expiry set")
```